**The Unsplash Plugin for Claude: Finding and Bookmarking Images**

Unsplash is listed in the Claude marketplace at claude.com/marketplace/plugins/unsplash under the tagline "Find and use free HD images." The plugin lets users find and use high-quality, free images from Unsplash, and its listing describes it as a "visual companion for creating websites, blog posts, presentations, and more." An "Add to Claude" link appears on the listing.

A tool, in this setting, is a named operation that the plugin provides. The Unsplash listing names 23 of them, and two groups match the first steps of working with images: finding them and setting them aside.

*Searching.* Six tools begin with the word "search." Four are named for the thing being sought: `search_photos`, `search_illustrations`, `search_collections` and `search_users`. The other two are `search_related` and `search_by_image`. A seventh tool, `upload_image_for_search`, belongs with this group although its name starts differently. Photos and illustrations therefore have separate search tools.

*Bookmarking.* Four tools deal with bookmarks. The names use the word "asset" for an item that is added or removed. One tool adds, `add_asset_to_bookmarks`, and one retrieves, `get_bookmarks`. Deletion comes in two forms: `delete_asset_from_bookmarks` names an asset as its object, while `delete_bookmarks` names the bookmarks themselves.

Together the seven search tools and four bookmark tools account for 11 of the plugin's 23 tools. The listing presents all of them by name, in alphabetical order, without individual descriptions.